**The session's project at the last calculation**

The project that a session had when the data was last calculated can receive that session's unassigned usage, which is usage that had no project when it occurred. Two conditions apply in Claude Platform's Usage and Cost Analytics API reports by project (beta, header `analytics-usage-cost-2026-08-24`). The usage must be from before December 15, 2026 (UTC), and the project's ID must start with `claude_proj_`. With any other form of ID, such as the `chan_` ID of an upgraded project, the usage is in the rows with no project.